A freelance software architect named Tomás has inherited a codebase whose modules don't line up cleanly, and he plans to split the work among several AI agents. He asks a colleague whether any Claude plugin claims to cover both the architecture side and the passing of work from one agent to another.

His colleague points him to Domain Driven Design, a plugin in the Claude marketplace on claude.com. Its listing describes it as "Principal Driven Domain Design" and names four things that it offers: principal-level domain architecture, reusable engines, module gap tracing, and explicit agent handoffs.

Two of these match what Tomás asked about most closely. Module gap tracing speaks to his mismatched modules, and explicit agent handoffs speaks to his multi-agent plan. All four items are the listing's own description of the plugin, which is made by Lex from SigmaStudioz.